Subscribers to a podcast-recommendation service each chat with Claude, and the Java backend marks whose request is whose by prepending a listener number to the prompt text. The developer wants a proper field for that link.

User profiles on Claude Platform provide one. In the Anthropic Java SDK the feature is non-beta. The `client.userProfiles()` service offers three calls: `create(...)` makes a profile, `retrieve(id)` fetches one by its id, and `list()` lists them.

The backend creates a profile for a listener and keeps the id that comes back. Each request for that listener then passes the id with `.userProfileId(id)` on `MessageCreateParams`.

```java
client.userProfiles().create(...)   // returns the profile and its id

.userProfileId(id)                  // on MessageCreateParams
```

The `MessageCreateParams` to import is the one in `com.anthropic.models.messages`, which matches `client.messages()`. A class with the same name exists in the beta package.